# Decision Guide: Chartering an MCP Working Group or an MCP Interest Group

A Model Context Protocol (MCP) community group is either a working group or an interest group, and the kind affects several details of its charter, the document that describes the group. The first question has the same answer for both: neither kind is exempt from the official MCP group charter template, so every charter follows it.

| Question | Working group | Interest group |
|---|---|---|
| Must the charter follow the template? | Yes | Yes |
| Where does the charter file go? | `docs/community/working-groups/<name>.mdx` | `docs/community/interest-groups/<name>.mdx` |
| Are sections marked **(WG only)** needed? | Required | Optional |
| Which existing charter is the example? | Transports | Security |

Both paths are inside the `modelcontextprotocol/modelcontextprotocol` GitHub repository, and `<name>` stands for the group's name.

**If the group is a working group,** place the file in the `working-groups` directory and complete each section that carries the **(WG only)** label. The Transports charter shows the template filled in for this kind of group.

**If the group is an interest group,** place the file in the `interest-groups` directory. The sections labeled **(WG only)** can be included or left out, as the group prefers. The Security charter is the filled-in model to read before drafting.

Picking the example that matches the kind of group matters because the two kinds treat **(WG only)** sections differently.